A sports-statistics site intends to remove its agent from one Kubernetes cluster and later reinstall it against the same PostgreSQL database. The agent runs on self-hosted Claude Managed Agents, and the database lives outside the cluster's `cma` and `cma-server` namespaces, so the uninstall leaves it alone.

The values needed to use that database again don't survive, because they sit in Secrets that are deleted with the namespaces. Before uninstalling, the site's developer copies three things: the database password, the encryption key, and any earlier keys listed in `CMA_STORE__CREDENTIALS_ENCRYPTION_KEYS_RETIRING`. They are held in the Secrets `cma-server-db` and `cma-server-keys`.

Those names have one exception. If the server values file sets `earlierNames: true`, the Secrets carry their earlier object names, and the developer needs to look them up under those names instead.